A small helper that takes a PDF link and a question is enough to query online documents with `claude-opus-5-6` from Python. Two conditions must hold: the platform accepts URL sources, and PDFs by URL have not been switched off by an admin of the organization. The helper below uses the Anthropic Python SDK and builds a `document` block whose source type is `url`.

```python
import anthropic

client = anthropic.Anthropic()

def ask_about_pdf(pdf_url, question):
    message = client.messages.create(
        model="claude-opus-5-6",
        max_tokens=1024,
        messages=[{"role": "user", "content": [
            {"type": "document", "source": {"type": "url", "url": pdf_url}},
            {"type": "text", "text": question},
        ]}],
    )
    return message.content
```